When a law student wants to "drop" a class in Anthropic's law-student plugin, the instructed response is an offer to archive it, not to delete it. Claude proposes tagging the class `[Archived — retain seed materials]` (seed materials are the student's study documents, such as prior outlines and old exams) and describes what will differ in outlines and flashcards. The rule against deleting any profile section comes from the `/law-student:customize` skill in the claude-for-legal repository.